**I've set up a few integrations before, so I assume I need to generate an API key before the Eno.vn plugin will talk to the marketplace. Correct?**

No, the Eno.vn plugin for Claude Code needs no API key. You sign in with your eno.vn account instead. The plugin reaches eno.vn, a marketplace in Vietnam, through an MCP server that eno.vn itself hosts. Searching listings, replying to chats and offers, and managing your shop all go through that hosted server, with your account sign-in taking the place of a key.